**Limit of 2 certificates reached on an MCP tunnel**

**Limit of 2 certificates reached** is the claude.ai state for a Claude Enterprise MCP tunnel that already holds two certificate authorities (CAs). Setup reports the same limit as a 400 with `maximum of 2 non-archived certificates`. To fit a new CA, revoke an unused certificate together with the person who runs the tunnel stack. Choose carefully: any install that still uses a revoked CA fails its requests immediately, and the failures last until an Owner adds that CA again or you replace it.